**Configuring a defined agent's skills, servers and limits (Python Agent SDK)**

Skills, memory and MCP servers became configurable on an agent's definition in version 0.1.49 of the Claude Agent SDK for Python, through the fields `skills`, `memory` and `mcpServers`. Disallowed tools, a maximum number of turns and an initial prompt came later, in version 0.1.51, as `disallowedTools`, `maxTurns` and `initialPrompt`. All six fields belong to the type named `AgentDefinition`.